**Cases an allowlist doesn't cover**

During development or in a self-hosted deployment, an MCP App may run as a custom or local connector, which has no allowlist at all. Within the Connectors Directory, a web destination might be unlisted or might have been added after the last published update, and a `ui/open-link` request might lack a user gesture. None of these cases qualifies for the bypass, so the app needs to keep working when Claude shows its **Open external link** modal.